**Q: I believe UV-Vis readings go under the spectrophotometry schema in ASM, with wavelength in nanometres. Have I got that right?**

You have. The schema overview in the instrument-data-to-allotrope skill, from Anthropic's bio-research plugin, files UV-Vis under spectrophotometry and gives the Allotrope Simple Model (ASM) schema as `spectrophotometry/REC/2024/06/spectrophotometry.schema.json`. Its key fields are `absorbance`, which is dimensionless; `wavelength`, in nm; `transmittance`, as a percentage; `pathlength`, in cm; and `concentration`, given with its units. Note that path length is listed in centimetres while wavelength is in nanometres.